An orchestra's IT volunteer wrote a page counter and a sort function just to show the upload history of the program-notes plugin. With the Claude Enterprise Plugins API and the Python SDK, neither is necessary. `GET /v1/organizations/plugins/{plugin_id}/versions` returns a plugin's versions by `created_at` in descending order, so the newest comes first and is the one named by the plugin's `latest_version_id`. The `limit` parameter accepts 1 to 1,000.

```python
import anthropic

client = anthropic.Anthropic()

versions = client.organization.plugins.versions.list(
    "plugin_01Hq3vX8kZcN2mB7pR4tY9wL", limit=50
)

for version in versions:
    print(f"{version.id}: {version.manifest_version}")
```

The loop requests more pages by itself as needed, so a history longer than 50 versions still prints in full. The Enterprise Admin API key must have the `read:plugins` scope.